"Clear to send", "Changes needed" and "Escalate" are the three possible verdicts on a reviewed offer letter. After the verdict come findings on jurisdiction, classification, restrictive covenants, jurisdiction-specific requirements and the offer letter, and then a list of action items. Because the analysis uses the rules of the place where the employee works, a note warns that a changed work location or a role spanning jurisdictions may mean the review does not apply as written. This is the output format of the hiring-review skill in Anthropic's employment-legal plugin (claude-for-legal).